**The `--self-test` mode of `drop_block_probe.py`**

`drop_block_probe.py` is Anthropic's Python probe for preserved thinking, the Claude API behavior in which a `thinking` block's `signature` records the system prompt, tools and messages that preceded it. Its `--self-test` mode runs one deliberately broken conversation and confirms that the API's prefix check notices and reports the break. On models with preserved thinking, such as Claude Fable 5.2, this shows that the check really runs on your requests. Counts of prefix breaks deserve trust only after the self-test has passed.

```text
python3 shared/preserved-thinking-migration/drop_block_probe.py --self-test --model <the target model id> --yes
```